Only a `name` and a `model` are required to define a new worker on Claude Managed Agents. The definition can also carry `system`, `tools`, `mcp_servers`, `skills`, `multiagent`, `description` and `metadata`. Sent to the agents endpoint, with `BASE` as the API's base URL and `H` as its headers, it produces a versioned agent:

```bash
curl -sS --fail-with-body "$BASE/agents" "${H[@]}" -d @agent.json
```

The CLI equivalent is `ant beta:agents create`. Creation happens once, and the reply returns an `id` plus a `version` beginning at 1; Anthropic's launch-your-agent skill keeps both.